Looking up a single Claude Tag channel in Terraform starts from the identifier Slack gave it, which begins with `C` or `G` and is reported as `slack.channel_id`. The channel object's own `id` is the wrong value for this lookup. Passing Slack's identifier returns just that channel, and a channel that is not set up yields an empty result. The argument that does this is the optional `slack_channel_id` (String) on the Anthropic provider's `anthropic_beta_claude_tag_slack_channels` data source.

```hcl
data "anthropic_beta_claude_tag_slack_channels" "one" {
  slack_workspace_id = "T0123ABCD"
  slack_channel_id   = "C0456EFGH" # Slack's identifier
}
```